When a user says "turn this into a skill" about work already done in the conversation, Claude's first move is to go through the history. It pulls out which tools were used, the order of the steps, where the user made corrections, and what input/output formats appeared. Gaps may remain for the user to fill, and the user's confirmation should come before moving on. The `skill-creator` skill in Anthropic's anthropics/claude-plugins-official repository gives this instruction in its step named "Capture Intent".